Adding Sign in with Claude (beta) to an account that is already logged in calls for a protected form. Begin Step 1, the redirect that starts the sign-in, from a `POST` form instead of a plain link, and cover it with cross-site request forgery (CSRF) protection using a token tied to the session. Display the account's verified email address on the form, and prevent other sites from framing it. Someone can trick a browser into logging in to the wrong account, for example with an emailed sign-in link, and linking Claude there would send the user's later sign-ins to it.